**Q: No EFS traffic has gone to this customer's linked workspace since we rerouted it. Is their bucket now disconnected?**

It's still connected. On Claude Platform, moving a customer's requests off Enterprise Frontier Safeguards (EFS) changes where new requests go, but a customer-held bucket, along with any key, stays attached to the customer's linked workspace (the workspace linked to their user profile).

The bucket detaches when you archive that linked workspace. Treat archiving with care, since it can't be undone. The workspace's files and message batch results aren't deleted by it, yet you lose the ability to download or delete them. Anthropic also might not read a customer's response to a Safety Case after the bucket is detached, so open cases should be closed first.